Two teams at a gym chain run separate Kubernetes installs for a membership assistant. One creates its credentials in the cluster by hand, while the other has software that writes them in. They want to know whether one swap procedure covers both.

It doesn't. A Helm install of a Claude Enterprise MCP tunnel takes a new connect token in one of two ways, depending on who writes the Secret.

| Who writes the Secret | Procedure |
|---|---|
| You create it yourself | Store the token in a new Secret, set its name in `tunnel.connectTokenSecret`, and apply the change. |
| A secrets tool writes it | Keep the Secret, have the tool write the new token, confirm that the Secret holds it, set `tunnel.tokenVersion` to any new value, and apply the change. |

Either way, wait until the old pods are gone and each new pod is Ready (connected to Anthropic).